**A 30-minute pause on quick replies**

Annika, an on-call engineer for a ferry operator, is debugging a ticketing outage with Claude Code on Google Cloud's Agent Platform. Replies slow down, and she doesn't want to wait out the half hour her terminal announces:

```
Fast mode paused: your cloud provider refused a fast request · trying again in 30m
```

Fast mode is the high-speed configuration that makes supported models up to 2.5x faster at a higher cost per token. This message appears when a fast mode request gets a 403 or 404 error. Her session has fallen back to standard speed in the meantime.

To try sooner than 30 minutes, Annika runs `/fast on`. On Agent Platform, this behavior requires Claude Code v2.1.323 or later. Claude Models on Google Cloud (Anthropic managed) shows the same message for the same errors, and `/fast on` retries early there as well.